An artifact in a Claude Enterprise chat can be revised over several turns, keeping one `id` while each revision receives a new `version_id`. To read a particular revision, such as `claude_artifact_version_01KmNpQrSt3UvWxYz5AbCdEfG`, send that version identifier to the Compliance API. Parse the reply as JSON, because unlike a file download it isn't a binary stream: the text is in `content`, alongside `title` and `artifact_type`. The endpoint for this is Download artifact content.